**The Kubernetes uninstall, by what it touches**

The Kubernetes uninstall of self-hosted Claude Managed Agents deletes the `cma` and `cma-server` namespaces with all their contents: Secrets, any database inside them, and the sessions' `/workspace` volumes. Session age offers no protection, so copy the files you need beforehand. Two things fall outside its reach. A database beyond those namespaces is untouched, and with a storage class whose reclaim policy is `Retain`, the disks behind deleted volumes remain until you delete them.